Claude Code routines, automations configured once and run on a schedule, API call or event, were available at their April 14, 2026 launch to Claude Code users on Pro, Max, Ultra, Team and Enterprise plans, provided Claude Code on the web was enabled. A user creates a routine by going to claude.ai/code or by typing this in the CLI:

```
/schedule
```